**Max file size and count for a single Claude chat?**

Each file uploaded to a Claude chat can be up to 500MB, and one chat holds up to 20 files. Two more limits depend on the file type: images can measure up to 8000x8000 pixels, and PDFs can run up to 1000 pages. Staying under those numbers isn't always enough, because additional token limits may apply based on the length of the content extracted from your files. These figures are for chat uploads. Files added to a project's Files section follow different rules, including a 30MB cap per file.